**How do I tell what type of citation I'm holding?**

*Mixed inputs here: PDFs, text, search results. Each item in a Claude text block's `Citations` has the same static type in C#. How do I branch?*

Each entry in `TextBlock.Citations` is a `TextCitation`, a union type wrapping one specific location class. The Claude API C# SDK offers two ways in. You can pattern-match on `.Value`:

```csharp
switch (citation.Value)
{
    case CitationPageLocation p:
        Console.WriteLine(p.CitedText);
        break;
    case CitationsSearchResultLocation s:
        Console.WriteLine(s.Source);
        break;
}
```

Or you can call one of five methods: `TryPickCitationCharLocation`, `TryPickCitationPageLocation`, `TryPickCitationContentBlockLocation`, `TryPickCitationsSearchResultLocation` or `TryPickCitationsWebSearchResultLocation`. Watch the spelling: the two search-related methods use the plural `Citations`, while the first three use the singular `Citation`.